**What goes inside `.auth(...)` for an OAuth-protected MCP server?**

Take the Slack MCP server at `https://mcp.slack.com/mcp`. To store OAuth access to it in a Claude Managed Agents vault (the beta container for MCP credentials), Java code gathers the server URL, the access token, the expiry time and the refresh settings (`refresh` below, a built `BetaManagedAgentsMcpOAuthRefreshParams`). The Anthropic Java SDK class that bundles these for the `auth` field of `CredentialCreateParams` is `BetaManagedAgentsMcpOAuthCreateParams`.

```java
CredentialCreateParams.builder()
    .displayName("Alice's Slack")
    .auth(BetaManagedAgentsMcpOAuthCreateParams.builder()
        .mcpServerUrl("https://mcp.slack.com/mcp")
        .accessToken("xoxp-...")
        .expiresAt(OffsetDateTime.parse("2026-04-15T00:00:00Z"))
        .refresh(refresh)
        .build())
    .build();
```